Tier 7 of the Claude for Manufacturing access ladder, the scheduled export contract, carries a stated repercussion: freshness is capped by the export cadence. Everything the plugin reports is as of the last drop, meaning the most recent exported file. The `custom-connector` skill regards this as fine for the `daily-production-report` and `quote-build` skills and not fine for a live breakdown diagnosis. It therefore tells Claude to say which skills degrade and by how much.